People with an amazing business idea who never felt they had "the permission to create software in their life" are now doing "that 0 to 1, complete in Replit." The observation belongs to Michele Catasta, Replit's President and Head of AI, who says such people approach him. Anthropic's case study quotes him to illustrate a pattern Replit's leadership kept seeing: people with business ideas did not see themselves as software developers and did not try to learn.